**Why a one-step cutover is risky even with room under your limits**

A team sending large volumes to Claude Opus 5.5 on the Claude API might assume it can redirect everything to Claude Opus 5.6 overnight, since the two models share rate limits and custom limits are part of what they share. One constraint is not shared, though. Heavy workloads should move over a little at a time, because Claude Opus 5.6 is subject to its own ramp limit.